A bike-repair booking assistant on `claude-haiku-5-5` has one catch-all handler for failed Claude API requests. Its developer wants a separate path for the 400 raised when a thinking block fails the prefix check. That check fails when content before the block changed after Claude produced it. She looks for a structured field to key on and finds none that works.

Every 400 from the Claude API has the type `invalid_request_error`, and this error carries no `error.details.error_code`. The `message` field is the only identifier, which makes this error an exception to the general advice against matching error text. She should match one phrase and nothing around it, because the rest of the message can change:

```python
PHRASE = "The block is bound to a different conversation"

def failed_prefix_check(message: str) -> bool:
    return PHRASE in message
```